If you want to read a summary of what `claude-opus-5-6` reasoned about while streaming a Messages API response, turning on adaptive thinking is not enough. Claude 4.7 and later models, along with Claude Mythos Preview, default to the `"omitted"` display setting, under which thinking deltas carry no text. In the Python SDK, the fix is to add `"display": "summarized"` next to `"type": "adaptive"` in the `thinking` parameter.

```python
import anthropic

client = anthropic.Anthropic()

with client.messages.stream(
    model="claude-opus-5-6",
    max_tokens=20000,
    thinking={"type": "adaptive", "display": "summarized"},
    messages=[{"role": "user", "content": "Find the GCD of 1071 and 462."}],
) as stream:
    for event in stream:
        if event.type == "content_block_delta":
            delta = event.delta
            match delta.type:
                case "thinking_delta":
                    print(delta.thinking, end="", flush=True)
                case "text_delta":
                    print(delta.text, end="", flush=True)
```